**`--chrome` (Claude Code CLI)**

`--chrome` is the Claude Code command-line flag that enables Chrome browser integration. The integration serves two purposes: web automation and testing. The flag is added to the `claude` command when starting Claude Code, and in its basic form no value follows it:

```bash
claude --chrome
```